Noor keeps a large repository as one project in Claude Desktop on 3P and its `mobile` subfolder as a second project for another customer. Her local Code sessions in `mobile` appear under the mobile customer in the cost data, while a teammate's sessions in the same layout carry no project label at all.

The labels are usage tags (beta), which administrators define and users fill in to track cost. A Code session can get tags from a project, and the result for a folder that belongs to two projects depends on the version. In Claude Desktop 20.12914.0 or later, the session gets the tags of the project whose folder is nearest, here the mobile project. If both projects have the same folder, it gets neither project's tags. In earlier versions the session gets neither project's tags, so the teammate should check the installed version.